A senior associate spends her week hunting for information, drafting documents and working through structured data, and she asks which of those chores a new platform at her firm actually covers. If the platform is Legora, Anthropic's customer story lists three ways in which Claude is integrated across Legora's legal technology stack. The first is assistant tools, which help lawyers quickly find relevant information and draft documents. The second is tabular review capabilities, used for analyzing structured legal data. The third is agentic workflows, which adapt to different practice areas and case types. Her searching and drafting match the assistant tools, and her structured data matches tabular review. The story describes the whole as a comprehensive AI system that adapts to how lawyers actually work.